**Q: Does `otelHeadersHelper` affect which managed source supplies Claude Code's OTEL variables?**

Yes. Claude Code handles telemetry variables (`OTEL_EXPORTER_OTLP_*`, `OTEL_LOG_*`, `OTEL_LOGS_EXPORTER`, `ENABLE_BETA_TRACING_DETAILED` and `BETA_TRACING_ENDPOINT`) as one unit, and a managed source that delivers the `otelHeadersHelper` credential key claims that unit.

Claiming the unit and supplying it are different. The source provides those variables only when it is the selected source, meaning the one managed source that Claude Code picks by rank among server-managed and endpoint-managed settings. A source that delivers `otelHeadersHelper` without being selected contributes none of the telemetry variables, and it still blocks lower-ranked sources from filling them in. This rule is part of the `env` merging behavior in v2.1.223 or later.